**I preinstalled Claude Code for Claude Desktop SSH sessions as `ccd-cli/<version>/claude`, the same layout as the remote server. Is that correct?**

It isn't, because the two programs are named differently under `/usr/libexec/claude-desktop-ssh`. The remote server is a file called `server` inside a folder named for its version. Claude Code gets no version folder: the file itself is named for its version and sits directly in `ccd-cli`.

```text
/usr/libexec/claude-desktop-ssh/srv/<SSH helper version>/server
/usr/libexec/claude-desktop-ssh/ccd-cli/<Claude Code version>
```

These names are among the conditions for preinstalled programs on Linux SSH hosts, which Claude Desktop uses when `sshHostProgramsPreinstalled` is `true`. If a condition isn't met, users can get the card "Ask your admin to check Claude's installation". The two version values come from the Claude Desktop release notes.